**Rewriting a string system prompt so it can hold a cache marker**

Manual prompt caching in the Claude API attaches its marker to a content block, and a plain string has no key to hold one. Python code that passes the system prompt as a string therefore changes shape when it moves to manual caching: the wording goes into the `text` field of a text block, the block gains `cache_control`, and `system` receives a list of text blocks.

```python
# Before: plain string
system = "You are an expert on this large document..."

# After: list of text blocks, marked for caching
system = [{
    "type": "text",
    "text": "You are an expert on this large document...",
    "cache_control": {"type": "ephemeral"}
}]

response = client.messages.create(
    model="claude-opus-5-6",
    max_tokens=16000,
    system=system,
    messages=[{"role": "user", "content": "Summarize the key points"}]
)
```